**Does a budget restrict shell commands, or only the agent overall?**

*I set a budget on my Managed Agents setup and figured that covered the shell too. A colleague says `bash` is governed by different settings. Who's right?*

Your colleague is. Claude Managed Agents (beta) has two sets of limits here, and they overlap only partly.

| Component | Limited by |
| --- | --- |
| Agent loop (on Anthropic's servers) | Tool set, permission policies, budget |
| `bash` and file tools (in the sandbox) | Environment networking, tool set, permission policies |

The tool set and permission policies apply to both. The budget belongs to the agent loop's limits, and its amount is in cents, so "500" means $5. Environment networking belongs to the limits on `bash` and the file tools. None of these replaces another, so a budget is no substitute for restricting the network.